**Making an agent available to a run's plan in Terraform**

To let a workflow run's plan use a predefined Managed Agents agent, a Terraform configuration can identify it by ID and by version number. The ID is a string, the version is a number no lower than 1 when given, and neither is required. In Anthropic's Terraform provider these are the `id` and `version` attributes of the `agent` block, written as an entry of `multiagent.multiagent_20261001.workflows.enabled.predefined_agents` on the `anthropic_beta_agent` resource.

```terraform
predefined_agents = [
  { agent = { id = anthropic_beta_agent.example_beta_agent.id, version = 2 } }
]
```